**A complete starting point for describing a login server**

Chen, a bootcamp graduate building a plant-nursery connector for Claude, needs to publish a description of his sign-in server and keeps guessing at field names.

That description is RFC 8414 authorization server metadata, which Claude fetches to locate the `/authorize` and `/token` endpoints. Anthropic's example Express server for lazy authentication (OAuth deferred until a protected MCP tool is called) builds it in TypeScript:

```ts
function authorizationServerMetadata() {
  return {
    issuer: BASE_URL,
    authorization_endpoint: `${BASE_URL}/authorize`,
    token_endpoint: `${BASE_URL}/token`,
    scopes_supported: ["profile", "orders:read"],
    response_types_supported: ["code"],
    grant_types_supported: ["authorization_code", "refresh_token"],
    token_endpoint_auth_methods_supported: ["none"],
    code_challenge_methods_supported: ["S256"],
    client_id_metadata_document_supported: true,
  };
}
```

Claude checks two of these values before using a Client ID Metadata Document, the method where its `client_id` is an HTTPS URL: `"none"` in `token_endpoint_auth_methods_supported` and `client_id_metadata_document_supported: true`. The example serves the document at `/.well-known/oauth-authorization-server`.